Every Friday, release manager Aiko ships a new build of her company's booking site. She wants PagerDuty to be told each time a release goes out or a setting is changed, along with a link to the release notes.

The PagerDuty Events API v2 has a dedicated endpoint for this. According to the endpoint reference in the pagerduty-api skill of claude-tag-plugins, `POST /v2/change/enqueue` submits a change event, meaning a record of something like a deploy or a config change. It is distinct from `POST /v2/enqueue`, which triggers, acknowledges or resolves alerts. The body has this shape:

```
{"routing_key","payload":{"summary","source","timestamp","custom_details"},"links":[{"href","text"}]}
```

Aiko's release script sends the request to `https://events.pagerduty.com`, describes the deploy in `summary`, and adds the release notes under `links` with an `href` and a `text` label. The `routing_key` authenticates the call.